Recording how a company really runs is one job of FDE App, a Claude marketplace plugin described as a Forward Deployed Engineer. Per its listing, that job includes taking in transcripts, documents and exports, along with interview plans, roles, workflows, step-by-step SOPs (standard operating procedures), tools and data architecture, and a company profile. The component that does this work is named "map".